`httpx2.BaseTransport`, `httpx2.AsyncBaseTransport` and `httpx2.Proxy` stand in for four HTTP type aliases that the `anthropic` Python SDK removed in 1.x. `httpx2` is the maintained fork of `httpx` that the SDK's HTTP layer moved to. Imports and references to the old aliases break and are replaced as follows:

| Removed in 1.x | Replacement |
|---|---|
| `anthropic.Transport` | `httpx2.BaseTransport` |
| `anthropic._types.AsyncTransport` | `httpx2.AsyncBaseTransport` |
| `anthropic.ProxiesTypes` | `httpx2.Proxy` |
| `anthropic._types.ProxiesDict` | `httpx2.Proxy` |